**Q: I'm new to Zoom's CX Analytics and want to pull historical data on queues, agents and so on. Is there a pattern to the scopes for those datasets?**

There is. In the granular OAuth scopes reference of the partner-built Zoom plugin for Claude (Anthropic's knowledge-work-plugins repository), CX Analytics is the Zoom Contact Center group called Reports V2. Each historical dataset endpoint there has its own scope shaped like `contact_center:read:dataset_<name>:admin`. The seven are:

```
contact_center:read:dataset_queue_performance:admin
contact_center:read:dataset_flow_performance:admin
contact_center:read:dataset_disposition:admin
contact_center:read:dataset_agent_timecard:admin
contact_center:read:dataset_engagement:admin
contact_center:read:dataset_outbound_dialer_performance:admin
contact_center:read:dataset_agent_performance:admin
```

No two dataset endpoints share a scope. List historical agent timecard dataset data, for example, maps to the `dataset_agent_timecard` line, and List historical disposition dataset data maps to `dataset_disposition`.